**Writing the KMS policy by hand for Claude CMEK. How exactly is the organization check shaped, and is it optional?**

It is required. For a customer-managed encryption key (CMEK) in AWS KMS, verification in Claude fails when the key policy lacks the `kms:EncryptionContext:anthropic:org_uuid` condition. The operator is `StringEquals`, and the value is an array containing your Anthropic organization ID:

```json
"Condition": {
  "StringEquals": {
    "kms:EncryptionContext:anthropic:org_uuid": ["<ORGANIZATION_UUID>"]
  }
}
```

This block belongs in the `AllowAnthropicCMEKCrypto` statement, the one that grants `kms:Encrypt` and `kms:Decrypt` to Anthropic's IAM role. Swap `<ORGANIZATION_UUID>` for the bare UUID and leave the `org_` prefix off. Keep the square brackets around the value as shown.